**Must I re-upload everything whenever a stream cuts out?**

*Our rule today: if a streamed turn on a Claude message thread ends without `message_stop`, resend the whole history. Overkill?*

Resending the history is the second step. On message threads (Claude API, beta), first send the same continue request again, meaning the request with only the new messages and `previous_message_id`. If it returns `thread_already_continued` or `thread_continue_in_flight`, replay the full conversation, with `system` and `tools`, in a new `"thread": {"type": "create"}` request.

The SDK thread helper doesn't retry the continue request after a dropped stream.

One exception applies when the request used a strict tool or a JSON output format. In that case, don't run the response's tool calls or continue the thread. Start a new thread that leaves out the response.